**Q: I'm passing the Meeting ID from the API into the Zoom Meeting SDK for Web, which I assumed was the right value. Why do I get "Meeting does not exist"?**

The Meeting ID from the API is the wrong value here. For "Meeting does not exist" (Error 3001 or 3610), the troubleshooting guide in the Zoom plugin from Anthropic's knowledge-work-plugins repository says to use the 9-11 digit meeting number instead, and to check it for typos. If the number is correct, the guide lists two other causes. The meeting may have been deleted or may have expired, in which case you create a new one. Or the meeting may not have started yet, so you wait for the host or enable "join before host".